**Read tool results and `max_buffer_size` (Python Agent SDK)**

The Read tool lets Claude read a file, and its result for a whole PDF holds the file's base64 encoding twice. In the Python Claude Agent SDK, this doubling means a PDF of about 393 KB or more can reach the default `max_buffer_size`, the 1,048,576-character limit on one message from Claude Code. Screenshots are doubled in the same way: a tool result that contains one carries the base64 twice, whether it came from Read or from an MCP (Model Context Protocol) tool. A message over the limit raises `CLIJSONDecodeError`.